"Just allow their account," suggests a product manager at a language-flashcard company, whose agent runs sandbox code with a voice-recording studio's Claude API key. The company's organization is on Claude Models on Google Cloud (Anthropic managed), and that rules the shortcut out.

In Claude Managed Agents (beta), the trusted organizations list lets another organization's credentials work in your sandboxes. It isn't available when the session's organization, the one that runs the session, matches any one of these:

- HIPAA readiness is turned on.
- It's on Claude Platform on AWS.
- It's on Claude Models on Google Cloud (Anthropic managed).
- It belongs to a K-12 school or district.

The flashcard team therefore moves the Claude API calls out of its `limited` cloud sandbox. A call whose result the agent needs during the session becomes a narrow custom tool that the application runs and whose input it checks.